Someone building a hiking planner in C# needs Claude to know that the trail-conditions lookup takes one piece of text, a place, and that the place cannot be skipped. How does he describe that argument?

With the tool runner in the Claude C# SDK (beta), which runs tools automatically when Claude calls them, he writes the JSON schema himself. It goes in the `InputSchema` of the `BetaTool` that serves as the `Definition` of a `BetaRunnableTool`. `Properties` is a dictionary from argument name to `JsonElement`, and each entry comes from serializing an anonymous object with `JsonSerializer.SerializeToElement`. `Required` lists the mandatory names.

```csharp
InputSchema = new InputSchema
{
    Properties = new Dictionary<string, JsonElement>
    {
        ["location"] = JsonSerializer.SerializeToElement(
            new { type = "string", description = "Trailhead town and state" }
        ),
    },
    Required = ["location"],
},
```

This needs `using System.Text.Json;`, and `InputSchema` here is the type from `Anthropic.Models.Beta.Messages`.